# Questions and Answers: MCP Servers and External Services in plugin-dev

The plugin-dev plugin (Plugin Development Toolkit) gives Claude Code seven skills for building plugins. One of them, mcp-integration, covers Model Context Protocol (MCP) server integration.

**How does the toolkit handle a service such as Asana?**
Its README gives a three-request sequence. "Add Asana MCP server with OAuth" goes to mcp-integration, which covers SSE servers. "Use Asana tools in my commands" is answered by that skill's tool-usage reference. "Structure my plugin with commands and MCP" brings in plugin-structure, which provides patterns.

**Which security practices do the skills call for?**
Under the heading "Security First," the skills recommend HTTPS/WSS for MCP servers and environment variables for credentials. The same list includes the principle of least privilege and input validation in hooks, the event-driven automation a plugin can define.

**Have the MCP examples changed since the first release?**
Yes. The initial release, version 0.1.1, shipped seven skills and three validation agents. In version 0.1.2, two MCP reference examples were changed to run a bundled server rather than an npm package.

**What is the guidance based on, and how is it written?**
All plugin-dev skills, mcp-integration included, are based on official Claude Code documentation and take a security-first approach. Their descriptions are written in the third person, in the form "This skill should be used when...", with strong trigger phrases for reliable loading, and the imperative/infinitive form is used throughout.